An engineer at a newspaper locked the newsroom's style-guide plugin to a tested version, so that pipeline uploads would wait for approval. She assumes nothing else can reach the journalists either, although an administrator sometimes edits the same plugin in claude.ai.

The lock she set is a pin, made in the Plugins API for Claude Enterprise organizations by setting the plugin's `served_version_id`. Its guarantee is narrower than she thinks. Her own uploads are always held back: once the plugin is pinned, each one is stored without being served. A version that an administrator saves in claude.ai is different, because the pin does not always hold it back.

Her pipeline should therefore record the ID of each version it sets, and send that ID with `POST /v1/organizations/plugins/{plugin_id}` on every run. Each successful request sets the pin through the API again.